**Zoom UI Toolkit session config**

The session config for the Zoom Video SDK UI Toolkit is an object with `videoSDKJWT`, `sessionName`, `userName` and `featuresOptions`. `videoSDKJWT` holds the signature returned by the app's backend, and `featuresOptions` turns on individual features with `{ enable: true }`. The Zoom plugin for Claude gives this example:

```typescript
const config = {
  videoSDKJWT: signature,
  sessionName,
  userName,
  featuresOptions: {
    video: { enable: true },
    audio: { enable: true },
    share: { enable: true },
    chat: { enable: true },
    users: { enable: true },
    settings: { enable: true }
  }
};
```